**Reporting mismatched numbers and contradicted claims in a deck**

When two slides show different values for a figure, the report format of Anthropic's ib-check-deck skill records the issue name, the slides, each slide's value and a recommended action, under the heading Number Consistency. When the data contradicts the deck's wording, the entry goes under Data-Narrative Alignment and uses these fields:

```markdown
   - Claim: "[quoted text]"
   - Data shows: [contradiction]
   - Action: [recommendation]
```

Together the two subsections form the Critical Issues section of the Deck Check Report template in the Pitch Agent plugin of anthropics/financial-services.